Data handling status for Claude Managed Agents self-hosted sandboxes (beta) has two entries, and both read "Not eligible": HIPAA and zero data retention (ZDR). A self-hosted sandbox runs the agent's tool calls on your infrastructure while Anthropic runs the agent. The two entries differ in one respect. The ZDR entry carries an exception for self-hosted Managed Agents under Legacy ZDR, whereas the HIPAA entry lists none and covers all Managed Agents sub-features.